`prompt-audit` and `/claude-api cost-optimize` differ in how they work with the developer. The cost workflow, which lowers Claude API spend per completed task, is interactive by design, unlike the prompt audit, and nobody should expect it to complete in one shot. When context for a cost lever is missing, or a step would spend real money, it works through the matter with the developer instead of assuming.